**Worked example: checking a plugin, a mod and a chart against Claude Code 2.1.336**

Suppose a developer maintains a Claude Code plugin and a mod, and also has Claude draw charts. After moving to version 2.1.336, she goes through three checks.

**First, the plugin.** Her plugin keeps files in its `bin/` folder. She runs the validator:

```bash
claude plugin validate
```

In 2.1.336 this command warns about a plugin with files in `bin/`, because claude.ai refuses such a plugin. She then runs the stricter form:

```bash
claude plugin validate --strict
```

With `--strict`, the same plugin now fails validation.

**Second, the mod.** Mods build on APIs that Claude Code provides, and this version added two. Her mod needs a child process that keeps running, so `$.process.open` fits, since it holds a long-lived child process. She also wants the mod to know whether the user is reading earlier output. For that there is `view.isScrolledBack`, which tells when the fullscreen transcript is scrolled away from the bottom.

**Third, the chart.** To try out a layout, she has a bar chart drawn from made-up values using dataviz, a skill bundled with Claude Code. The skill was updated in 2.1.336 to mark charts drawn from made-up values as simulated, with the mark on the chart itself. It was also updated to keep a bar's end label to one number.